**Q: Our Claude organization has a GitHub organization whose teams don't want Claude Approvals anymore. Is there an admin switch for just that one?**

There is, if you have an Owner role or the Claude Ship Admin permission. Go to **Organization settings > Claude Ship** (claude.ai/admin-settings/claude-ship), click **Edit** on the GitHub organization's row, and turn off **Claude Approvals**. The same steps work for a single repository whose **Edit** dialog shows **Claude Approvals**.

Claude Approvals is the pull request check that reports who still has to approve, so prepare GitHub first: turn on **Dismiss stale pull request approvals when new commits are pushed** where approvals are required, and remove the check from the required checks of each branch protection rule and ruleset. Finish by dismissing Claude's approving reviews on open pull requests.